**EFS on cloud platforms when a BAA is in place**

*Company has a BAA with Anthropic. Some teams call Claude on Amazon Bedrock, others on Google Cloud. EFS possible on either?*

Not currently. For a company that has a Business Associate Agreement (BAA) with Anthropic, Enterprise Frontier Safeguards (EFS), which is in beta, is unavailable on Amazon Bedrock and on Claude Models on Google Cloud (Google managed).

Claude Platform has its own limit: accepting the terms there grants EFS only to organizations that don't process protected health information (PHI), whether or not a BAA exists. If your company also has Legacy Zero Data Retention (ZDR) alongside the BAA, EFS belongs in a new organization.